When a Claude computer use agent misbehaves, the fault may sit in the harness, the screenshots, or the model, and the usual cycle of logging, re-running and poring over transcripts can be too slow to settle which. Anthropic's May 13, 2026 best-practices guide offers three optional debugging aids for that situation; an integration works without any of them. They ship as side utilities in Anthropic's computer use reference implementation and are called the trajectory viewer, the tool debug panel, and the localization playground.